**Verifying that a Claude model migration is complete**

*I searched our repos and replaced the deprecated model ID everywhere I found it. How can I confirm that nothing else is still calling it?*

Audit your actual API usage in Claude Console. The steps are short:

1. Open the Usage page at platform.claude.com/spending/api-usage.
2. Click **Export**.
3. Read the CSV file that downloads.

The CSV breaks usage down by API key and by model. Look through it for the deprecated ID, for instance `claude-opus-4-5-20251101`, and note which API keys appear with it. Those keys point to the places where your application still depends on the deprecated model, which lets you prioritize the remaining updates before the retirement date, when requests to that model begin to fail.